**MCP credentials in a Managed Agents vault**

An MCP credential is one kind of vault secret in Claude Managed Agents (beta), and it never enters the sandbox. What limits it is the URL of the MCP server that it is for. Vault secrets are kept outside the sandbox by design. The Managed Agents security settings do not secure the MCP server itself.